Someone curious about the Claude API doesn't have to begin by assembling HTTP headers or setting up a client SDK. The API can be tried in a browser first. The place to do that is inside the Claude Console, at the address `platform.claude.com/playground`, and it goes by the name playground.